Client code that waits for `advisor_tool_result` blocks will not find advice there in a Claude Managed Agents (beta) session, because consultations on that surface deliver through thread events. Configuration differs as well: `max_uses`, `max_tokens`, and `caching` are absent. These gaps separate the `advisor` member of the Managed Agents `multiagent` block from its Messages API counterpart, the server tool `advisor_20260301`.